A smart home assistant streams replies and closes any connection that stays silent for ten seconds. With strict tool use on Claude Sonnet 5.6, streams get cut midway, and the code is left holding a partial thermostat command.

Streaming structured outputs or strict tool calls from Claude Sonnet 5.6 calls for two changes. Output arrives in larger pieces, with up to 30 seconds between events, so the ten-second idle timeout has to rise to cover that gap.

The second change concerns incomplete calls. A tool call that never received its `content_block_stop` event is unfinished. The assistant must discard it, neither running the thermostat command nor sending the call back to the Claude API. A stream with such a call can end with an `error` event, so the stream handler should be ready for one.